The stakeholder-update skill in Anthropic's product-management plugin names four common mistakes in risk communication. The first is burying risks in good news, when important risks should lead. The second is vagueness, such as "There might be some delays", in place of saying what, how long and why. The third is presenting risks without mitigations, since every risk should come with a plan. The fourth is waiting too long: early, a risk is a planning input, and late, it is a fire drill.